**Postmortem: a "Disconnect Claude" button that disconnected nothing**

This illustrative incident involves a desktop note-taking app that uses signing in with Claude, a Beta Service whose details can change. The app is a public client, so it sends no client assertion.

**First fault: the wrong parameter.** The button's revocation request sent `user_profile_id`, and the revocation endpoint replied `unauthorized_client`. A public client gets that error for `connection_id` too. Neither value fits a sign-in, which has no user profile and whose token response lacks `connection_id`. The corrected request carries just `client_id` and `token`.

**Second fault: a stale token.** The app requests `offline_access`, so a sign-in establishes a sign-in connection linking the person to the app. One tester signed in on Monday and again on Thursday, both times with `offline_access`, and the button sent Monday's cached token. The connection stayed alive, because a token issued before the latest such sign-in can't end it. The app now sends the newest refresh token. The access token that arrived alongside that refresh token would serve equally well, and either one ends the connection together with all of its access and refresh tokens.

**A false alarm.** A trial build that omitted `offline_access` logged an empty `revoked_connection_ids` and was reported as a third bug. The response was correct. Such a sign-in forms no connection, so revoking its access token affects only that token.

**Changes made.** The button sends `token`, the cache is overwritten whenever new tokens arrive, and monitoring accepts an empty `revoked_connection_ids` for sign-ins without `offline_access`.